**Where is the endpoint for creating user profiles on Amazon Bedrock?**

*I want my Claude requests on Bedrock tagged per end customer, but I can't find a way to create the profiles there. What's the path?*

There isn't one. Amazon Bedrock doesn't have the `/v1/user_profiles` endpoints, and neither do Vertex AI or Microsoft Foundry. A user profile is the record that represents one of your end customers, so that requests can be attributed to that customer, and it can't be created on any of those three platforms.

You can still attribute your Bedrock traffic. Create the profiles in a Claude API organization (or, for Bedrock and Vertex AI, one on Claude Platform on AWS), link your AWS account to it, and then send the IDs on the Bedrock models and endpoints that accept them.